**Worked example: one follow-up task, with and without Claude's memory tool**

The Claude Cookbook context engineering tutorial (March 20, 2026) is a Python notebook that gives a research agent the Claude API memory tool, which stores notes in a `/memories` directory. `MemoryToolHandler` and `run_research_session` are the notebook's own helpers. Session 1 used a handler named `memory`, reviewed four model organisms and saved its findings. A follow-up task, `S2_TASK`, asked for a synthesis of eight organisms and was run twice:

```python
empty_memory = MemoryToolHandler()  # fresh, empty /memories
memory_s2_without = run_research_session(
    S2_TASK,
    memory_handler=empty_memory,
    max_turns=12,
    label="memory/s2-without",
)

memory_s2 = run_research_session(
    S2_TASK,
    memory_handler=memory,  # SAME handler as Session 1
    max_turns=12,
    label="memory/s2-with",
)
```

Reusing the `memory` instance is what hands over Session 1's notes. The fresh handler starts empty, which sends the agent back to the original documents.

| Run | File reads | Memory operations | Peak context (tokens) |
|---|---|---|---|
| Empty `/memories` | 8 | 2 | 333,977 |
| Session 1's notes | 4 | 3 | 172,623 |

The run with notes issued `view` on `/memories`, then `view` on the notes file of roughly 2,700 tokens. After that it read only the four reviews not yet covered: Drosophila, zebrafish, naked mole-rat and rhesus. Its third memory operation was a `str_replace` that updated the existing notes file, so no new file was created.

The saving rested on the quality of Session 1's notes, which were comprehensive. Had they been sparse or poorly organized, the follow-up session would have fallen back to re-reading the review documents. What memory is worth depends on the agent's judgment about what to write.